**Q: How do I make Claude ask before every web fetch in Code? Admin for Claude Desktop on 3P here.**

Set `WebFetch` to `"ask"` in the `builtinToolPolicy` configuration key. Every fetch that Claude makes in a Code session of Claude Desktop on third-party (3P) then requires approval. The setting isn't limited to Code: it also applies in the Claude tab, so users will see approval requests there too.

The egress allowlist, `allowedEgressHosts`, won't do this job. In Code sessions it doesn't block a fetch to an unlisted host, and in Auto mode (the default for new Code sessions) and bypass permissions mode Claude Code doesn't ask before that fetch. If you'd rather remove the tool, add `"WebFetch"` to `disabledBuiltinTools`, which has no such effect while Web Fetch is routed through your own MCP server.